# Briefing: Literature Review and Drug Discovery in the Bio-Research Plugin

**Subject.** Anthropic's Bio-Research plugin (anthropics/knowledge-work-plugins) describes two common workflows that draw on its MCP servers, the integrations that give Claude data sources and tools. Each server belongs to a category placeholder such as `~~literature`.

**Literature review.** The workflow has three steps: search the literature database for papers, get full text through journal access, and create figures with scientific illustration. Three providers share `~~literature`. The U.S. National Library of Medicine supports searches of biomedical literature and research articles, deepsense.ai gives access to preprints from bioRxiv and medRxiv, and Consensus offers AI-powered search and synthesis of peer-reviewed research. Journal access (`~~journal access`) comes from John Wiley & Sons, which provides academic research and publications. The illustration category (`~~scientific illustration`) is served by BioRender.

**Drug discovery.** This workflow also runs in three steps. It searches the chemical database for bioactive compounds, prioritizes targets with the drug target database, and reviews clinical trial data. The matching servers are deepsense.ai's bioactive drug-like compound database (`~~chemical database`), OpenTargets for drug target discovery and prioritization (`~~drug targets`), and the NIH/NLM clinical trial registry, again provided through deepsense.ai (`~~clinical trials`).

**Other servers in the package.** Sage Bionetworks covers collaborative research data management under `~~data repository`. Owkin, listed under `~~AI research`, provides AI for biology, covering histopathology and drug discovery. Benchling, a lab data management platform, occupies `~~lab platform`.

**Point to note.** Of these providers, deepsense.ai appears three times, once each for preprints, compounds and clinical trials.